An editor's tool at a small publisher reads a style note, lets Gabriel revise it, and saves it minutes later. If a colleague changed the note in between, Gabriel doesn't want his save to wipe out that change.

The beta Memories API for Claude Managed Agents offers `BetaManagedAgentsContentSHA256Precondition` for this. It applies a memory update only if the memory's current content has the hash given in `content_sha256`. When the hashes differ, the request fails with HTTP status 409, and the tool should retrieve the memory and retry.

There is one exception. If the memory already has exactly the requested `content` and `path`, the request succeeds even though the hashes differ. So if the colleague saved precisely the text Gabriel is now sending, at the same path, his update returns success rather than a 409.